**Read-only access and write access in the Contentful Remote MCP App: a comparison**

The Claude marketplace listing for the Contentful MCP plugin describes two ways of setting up the Contentful Remote MCP App, the app that gives space admins a dashboard for choosing exactly which Contentful tools AI clients can use. Both setups rely on Granular Tool Control, the feature that toggles individual tools on or off.

| | Read-only setup | Write setup |
|---|---|---|
| Listing's example users | Marketing teams auditing content | Developers building agentic workflows |
| Effect of Granular Tool Control | AI clients are restricted to read-only content queries | Write operations are enabled for agentic content pipelines |

Because each space gets its own configuration, one space can follow the first pattern while another follows the second.

The tool names on the listing show the kinds of operations that an admin is choosing among. For entries and assets, the listed tools include `create_entry`, `append_entry_field`, `archive_entry`, `delete_entry`, `archive_asset`, `delete_asset` and `create_upload_session`. Their names begin with verbs of change: create, append, archive and delete.

The tools for AI actions mix two kinds of verb. `create_ai_action` and `delete_ai_action` are named for adding and removing, while `get_ai_action` and `get_ai_action_invocation` are named for retrieval. Since tools are toggled one at a time, an admin can treat the two pairs differently.